`NextStreaming()` provides step-by-step streaming on `BetaToolRunnerStreaming`, the Anthropic Go SDK's tool runner for streaming responses from Claude. It takes a context, and ranging over its result yields events paired with errors. It is used together with `IsCompleted()`, which serves as the condition of an outer loop. In the code, `runner` is created by `client.Beta.Messages.NewToolRunnerStreaming`.

```go
for !runner.IsCompleted() {
	for event, err := range runner.NextStreaming(ctx) {
		// Handle streaming events...
	}
}
```